**`user` is null but `owner_user_id` has a value**

*Some Artifacts in my listing have an owner ID and no user object, and others have neither. I thought the two always matched. What's going on?*

They follow different rules in the Claude Compliance API's `GET /v1/compliance/apps/code/artifacts`. `owner_user_id` is null for Artifacts published by an agent session rather than a user account. Once set, it survives after the owner's account is deleted or the owner leaves every organization under the parent.

The `user` object, which carries `id` and `email_address`, is null in three cases: an agent session published the Artifact, the owner's account was deleted, or the owner is no longer a member of an organization the key may read. Both fields being null points to an agent session, while an ID without `user` points to one of the other two cases.